A session of 60-90 minutes leaves room for 15-20 questions at most. That is the reasoning behind a limit on question lists for due diligence meetings: anything longer will not get covered in the time. The guideline appears in the notes of dd-meeting-prep, the skill in the private-equity plugin of Anthropic's anthropics/financial-services GitHub repository that prepares users for management presentations, expert calls, customer references and advisor sessions.